A code review tool lets each team pick its model from a dropdown: Claude Haiku 5.5, Claude Sonnet 5.6, Claude Opus 5.6 or Claude Fable 5.2. The developer wants to know which settings can be shared across the four and which vary.

Size limits can be shared. All four models have a 1M token context window and a 128K max output on the synchronous Messages API.

Thinking differs. Each model uses adaptive thinking, where the model decides how much to think, steered by the `effort` parameter. On Claude Fable 5.2, Claude Opus 5.6 and Claude Sonnet 5.6 it is always on, whereas on Claude Haiku 5.5 it is on by default.

Leaving `effort` unset on the Claude API also gives different results: Claude Fable 5.2 defaults to `high`, while Claude Opus 5.6, Claude Sonnet 5.6 and Claude Haiku 5.5 default to `medium`.